**Reference card: effort changes and the prompt cache on the Claude Messages API**

**Two forms.** Effort can be varied inside a conversation through the top-level setting or through the per-message form. They affect prompt caching, the reuse of a prompt's leading portion (the prefix), in different ways.

| Form | Cache effect in mid-conversation |
|---|---|
| Top-level effort | Changing it can invalidate all or part of the cache |
| Per-message effort | Keeps the cache, on the models and `thinking` settings that accept it |

**Mechanism.** On the Messages API, the top-level effort shapes the rendered prompt. A new value partway through a conversation can therefore cost some or all of the cached content.

**Measurement.** A raw-API probe on a current top-tier Claude model produced these counts:

- Top-level effort switched: full prefix re-billed in 3 of 3 cases.
- Effort held the same: full prefix re-billed in 0 of 9 cases.

**Limit of the per-message form.** Its cache retention is conditional. Confirm that both the model and the `thinking` setting in use accept it before relying on it.

**Place in a cost search.** An eval-driven cost-reduction search looks for lower cost at equal-or-better quality, measured on the app's own eval. Its Step 0 is caching health. Caching is treated as configuration rather than as a lever to search over, and the accuracy of every later cost measurement depends on it. For that reason it is checked first and verified again after each lever change. Any effort decision counts as such a change.